Token use on the Claude API can be limited from two sides. When the aim is for the model to pace its spending over an entire multi-request loop, the limit has to be visible to it, and that visible but unenforced allowance is a task budget. When the aim is a ceiling that holds regardless of the model's behavior, the API enforces one on each individual response, unseen by the model, through `max_tokens`.